The Claude for Microsoft 365 add-in, for Excel, PowerPoint, Word, and Outlook, doesn't support Bedrock Mantle or custom Bedrock base URLs. Anthropic noted this limit in its November 20, 2026 changelog entry announcing that admins can manage the add-in's settings, in beta, from the Enterprise Admin Console they use for Claude Desktop.